Months ago, a résumé-review site added the SDK's client-side fallback middleware so that declined requests would be retried from its own servers. A new engineer wants a second safety net and proposes also letting the API retry on its side, reasoning that two layers beat one.

The API-side option is server-side fallback, a Claude Messages API beta enabled with the `fallbacks` field. It can't be layered this way. A request can't combine `fallbacks` with any of these three:

- the client-side fallback middleware
- a fallback credit token
- batch processing

The site has to choose one approach per request. Server-side fallback returns an answer in one round trip with no retry code, so adopting it means removing the middleware from those calls and sending the `server-side-fallback-2026-07-01` beta. Client-side fallback fits when the team wants the SDK to retry, or when its model or platform isn't supported server-side.